**Running terminal commands from a Claude Agent SDK agent**

If you want an agent to execute commands in the terminal as well as read files, the Claude Agent SDK has a tool for it named `Bash`. Put that name in the allowed tools, which is the list of tools you pre-approve. For TypeScript, the `options` object passed to `query` is:

```typescript
options: {
  allowedTools: ["Read", "Glob", "Bash"],
  permissionMode: "acceptEdits"
}
```

For Python, write:

```python
ClaudeAgentOptions(allowed_tools=["Read", "Glob", "Bash"], permission_mode="acceptEdits")
```

Tools left off the list are not removed; your permission mode governs calls to them.